The Members page in Claude Enterprise, at Organization settings > Members, is where you find people who have no group before migrating them to custom roles. Its Role and Group filters identify members who aren't assigned to any group. As an alternative, "Export CSV" downloads the full member list with role and group columns for review. Any unassigned members found either way should be added to the appropriate groups before the setup continues.